**How to start a Claude Enterprise MCP tunnel stack on Docker Compose**

These steps assume that the configs and certificates are in place. Run them in bash or zsh from the deployment directory.

**1. Store the connect token.** The tunnel client presents this token to Anthropic. The command below reads it without echoing it and writes it to `data/connect-token` with mode 0400, owned by user and group 65532.

```bash
(
  sudo -v && printf 'Connect token: ' && read -rs TOKEN; echo
  [ -n "$TOKEN" ] && printf %s "$TOKEN" |
    sudo install -m 0400 -o 65532 -g 65532 /dev/stdin data/connect-token &&
    sudo ls -l data/connect-token
)
```

Look at the listing before going on. The timestamp should be the current time, and the size should be greater than zero.

**2. Bring the stack up.**

```bash
docker compose up -d
```

**3. Read the tunnel client's log.**

```bash
docker compose logs tunnel-client | grep -E "relay authenticated|at capacity"
```

You want `relay authenticated` lines, which mean that Anthropic accepted the connect token and which list the names of your routes. You don't want any `at capacity` line. Passing this check is not proof of a working tunnel, because the domain and the certificate are confirmed only by a real tool call through it.

**4. Secure `data/`.** The directory now contains the connect token and the TLS key. Unless you chose to supply your own server certificate, it contains the CA key too. Apply your file-permission and encryption-at-rest controls to it, and regard anyone with Docker access as having root access. Keep an encrypted backup of the directory, and make a fresh one whenever you add a new CA or token.